To advise whether to bid on a job, the `customer-inquiry-intake` skill in Claude for Manufacturing needs to know what a plant can and cannot build: which materials it runs or refuses, what goes outside, the largest part that fits, certifications and their expiry, and the tightest tolerance actually demonstrated per process, since that number justifies turning work down. Lacking these, the recommendation carries no constraints and has to state that. Anthropic's plugin gathers them in onboarding group 7 as the capability profile.